**Which setting makes thinking summaries stream live on Claude Opus 5.6?**

*I assumed `display: "summarized"` always streams the summary while Claude is reasoning. On Claude Opus 5.6 I only get it at the end. What flag am I missing?*

You aren't missing one. On Claude Opus 5.6 and Claude Sonnet 5.6, the summary for each `thinking` block is delivered only once the reasoning in that block has finished. A `thinking` block is the part of a Claude API response that holds Claude's reasoning, and with `display` set to `"summarized"` it contains a summary in place of the raw thinking. No request setting changes this timing on those two models. The rule applies per block, so when a response has several thinking blocks, each summary waits for its own block's reasoning to end.